**What passed and failed in the Claude Cookbook RAG evaluation**

An answer that rephrased the reference, or elaborated on it without conflict, usually passed the recorded end-to-end evaluation in Anthropic's Claude Cookbook RAG (retrieval augmented generation) guide from July 2, 2024. An answer about prompt chaining that listed additional benefits such as clarity and traceability was accepted on those grounds. Answers failed when they left out something critical or contradicted the reference, which the evaluation called the Correct Answer. The model applying this substance-first standard was the judge, Claude 3.5 Sonnet.